**Three features marked "not available" for async tools**

Compaction on demand, batch processing and the SDK tool runner are the three Claude Messages API features that can't be combined with async tools, the tools whose calls can keep running while the conversation continues. The missing tool runner shapes the code most directly: no SDK helper drives the exchange, so the developer calls the Messages API directly and builds the async tool loop. Compaction at a token threshold is a different feature from compaction on demand, and it remains supported.